`phone_recording:read` is the Zoom classic OAuth scope for viewing the user's own call recording information. The classic OAuth scopes reference in the Zoom plugin (anthropics/knowledge-work-plugins) associates it with Get user's recordings, Get recording by call ID, Download a phone recording and Download a phone recording transcript. Its admin counterpart, `phone_recording:read:admin`, covers all users' recording information; it lists those four APIs and adds Get call recordings and Get meeting recordings.